**A helper script prints something a header can't carry**

If the script that provides your API key prints a value that can't go into an HTTP header, Claude Code catches it while running the script. The later check on request header values never receives that output, so you won't see an invalid request header value message for it. The error shown for the command configured in the `apiKeyHelper` setting is `Your apiKeyHelper script is failing`.